`remoteFileDownloads`, left unset, means `all` on a device where Claude Desktop finds no sign of an administrator, such as a managed profile, a policy, or Enterprise Admin Console configuration. Before Claude Desktop 6.6395.0, it means `limited`. This holds even if the organization manages the device, for example where users applied the configuration locally or a script copied the local configuration file. Enrolling the device in MDM isn't a sign by itself. To limit downloads from remote sessions on such a device, set the key to `limited`.